# Questions and answers: command limits in Claude Code

**Is a nonzero exit code always treated as a failure by the Bash tool?**

Not always. Claude Code sorts each result into valid or failure to decide how much output Claude sees inline. Exit code 0 is valid. Exit code 1 can also be valid, but only for the search commands `grep`, `rg`, `egrep`, `fgrep`, and `git grep`, for `find`, for `diff` and `git diff`, and for `test` and `[`.

**How can Claude get more of a successful build log inline?**

Use the `bashOutputMaxChars` setting. Its value is the number of characters of a valid result that Claude receives inline, with a maximum of 128,000. It suits verbose builds and full test-suite logs.

**What if the `BASH_MAX_OUTPUT_LENGTH` environment variable is set as well?**

`BASH_MAX_OUTPUT_LENGTH` is the variable for seeing further into failed output outside cloud sessions. If you configure both, `bashOutputMaxChars` overrides it.

**Can a command print an unlimited amount?**

No. Once a command's output goes past 5 GB, Claude Code stops that command.

**Does the PowerShell tool need its own timeout variables?**

It doesn't. PowerShell commands follow the Bash tool's foreground timeout rules and read `BASH_DEFAULT_TIMEOUT_MS` and `BASH_MAX_TIMEOUT_MS`, despite the `BASH_` prefix in those names.

**Is there a different limit for background commands?**

Yes, in unattended sessions. Background commands there have a time limit of their own, separate from the foreground timeout.